**Q: I use `fallbacks` on the Claude API and noticed token fields on a refusal. I never enabled fallback credit. Where do they come from, and can I send the token on my next `fallbacks` request?**

They come with the header. The two server-side fallback betas, `server-side-fallback-2026-07-01` and `server-side-fallback-2026-06-01`, also count as fallback credit betas. A refusal under either one has the token fields, and a request that used `fallbacks` can still come back with a fallback credit token when it ends in a refusal.

You can't combine the two in one request, however. A fallback credit token isn't accepted alongside the `fallbacks` field, so a request that carries the token must leave `fallbacks` out.